A graduate student has written a Model Context Protocol (MCP) server that wraps her lab's fluid dynamics code. She is graduating soon and hopes a community group will adopt the project and keep it running.

The MCP Scientific Computing Interest Group is not the one to take it over. Building or maintaining domain MCP servers, meaning individual servers for a particular software package, code or dataset, is out of its scope because that is not protocol work. Her server still matters to the group, though: such servers are valuable inputs to its use-case gathering. She should look elsewhere for a maintainer, and bring what she learned while building it, such as places where MCP did not fit her solver, to the #scientific-computing-ig channel on the MCP Contributors Discord.